A homebrewing assistant has tools that scale recipes and add hops to a shopping cart. Its developer wants to see the scaled quantities in code while the loop is running.

The Python tool runner (beta) in the Claude SDK offers `runner.generate_tool_call_response()` to inspect or compute the tool result; the TypeScript name is `generateToolResponse()`. The method really runs the turn's tool calls. That includes a turn that stopped with `schema_enforcement_failed`, the stop reason that models later than Claude 5.5 can give in the rare case that a response doesn't match your schema. The runner would otherwise skip those calls. Call the method only when the stop reason is `tool_use`:

```python
for message in runner:
    if message.stop_reason != "tool_use":
        continue
    tool_response = runner.generate_tool_call_response()
    if tool_response is not None:
        print(tool_response)
```